**Q: I'm converting a Claude Code `Stop` prompt hook into an agent hook. I assume the response format is identical, including `"impossible": true`?**

Only partly. Agent hooks (`type: "agent"`, experimental) do return their decision with `"ok"` and `"reason"`, like prompt hooks. They don't support the `impossible` field, though. In a prompt hook on `Stop` or `SubagentStop`, `"impossible": true` alongside `"ok": false` marks a condition that can never be satisfied, so Claude Code allows the stop. That field is unavailable once you switch types.

One more limit applies: the subagent that an agent hook spawns runs for up to 50 tool-use turns before returning its decision.